**Order of operations, please: start the self-hosted Claude Managed Agents servers first, or grant the Entra app role first?**

Grant the role first. This applies when you use the `azure` credential supplier, which sends Microsoft Entra ID tokens to your model gateway, and the gateway's app registration requires an app role. Assign that role to the server's own Azure identity, since that is the identity the token is issued to, and do it before you start the server.

The order matters because a later assignment isn't picked up right away. It takes effect only when the server gets another token. If the gateway's registration requires no app role, there is no assignment to make.